A room addition, a piece of furniture or a site concept can each begin as a plain description given to Claude. From that description, Claude generates models that the person who asked can then open, refine and share. This describe-and-generate workflow is what the SketchUp connector for Claude offers, according to the Trimble SketchUp entry in the Claude marketplace.